An IT lead at a regional furniture maker, Samuel, is setting up Claude in several Slack channels. He has to decide whose access Claude should act under: one common login for the whole group, each employee's own, or some mixture.

Claude Tag (beta), Anthropic's product for adding Claude to a Slack channel, gives admins three governance options with personal connectors, the tools each person has connected to their own Claude account. Samuel can provide access to a shared set of tools under an agent identity. He can have channel members use only personal connectors, which relies on the role-based access that already exists. Or he can decide tool by tool. One condition bears on the choice: personal connectors don't run unattended, so tools needed for scheduled routines should use shared connectors. Anthropic announced these options on September 24, 2026.